**Encrypted backup of `data/`**

An encrypted backup of `data/` belongs to every Docker Compose deployment of a Claude Enterprise MCP tunnel. The directory contains the TLS key, the connect token, and, unless you use your own server certificate, the key of the certificate authority (CA). A single backup taken at install time is not enough. Renew it after each new CA and after each new token.